**Q: Our team keeps its conventions in a CLAUDE.md file. Am I right that CodeRabbit's plugin for Claude Code picks those up by itself when it reviews code?**

Yes, that's right. The CodeRabbit plugin for Claude Code, which brings AI-powered code review into Claude Code, automatically incorporates your CLAUDE.md file into its reviews. It does the same with your project's coding guidelines. Because this happens automatically, a review started with `/coderabbit:review` draws on the CLAUDE.md file and the project guidelines, alongside the plugin's other analysis, without you having to bring them in yourself.